Sorting a new issue involves several questions: whether it reports a bug, requests a feature or asks a question; whether its priority is critical, high, medium or low; which labels fit; and whether an existing issue already covers it. If it seems to be a duplicate, a comment pointing to the original issue is called for. These are the instructions Claude receives in the prompt of the Issue Auto-Triage and Labeling workflow from the Claude Code Action solutions guide.

```text
If it appears to be a duplicate, post a comment mentioning the original issue.
```